# What "beta" means for Claude Managed Agents cloud sandboxes

Claude Managed Agents runs an agent inside a sandbox, and an *environment* is the saved configuration for that sandbox. When an environment has `type: cloud`, each session that references it receives a fresh, isolated Linux container. The alternative is a self-hosted sandbox, which runs on your own infrastructure.

Cloud sandboxes carry beta status, and that status is uniform along two dimensions.

**Across models.** The feature is in beta on every model that supports it. A session on `claude-opus-5-6`, one on `claude-sonnet-4-6` and one on `claude-haiku-4-5-20251001` all use a beta feature. Moving to a newer or older supported model does not lead to a non-beta version of cloud sandboxes.

**Across platforms.** Three platforms offer cloud sandboxes, each in beta:

| Platform | Status |
| --- | --- |
| Claude API | Beta |
| Claude Platform on AWS | Beta |
| Claude Models on Google Cloud (Anthropic managed) | Beta |

Claude Platform exposes features at this stage through *beta headers*. A beta header opens access to experimental features and new model capabilities ahead of the point where they join the standard API. The one that cloud environments require is `managed-agents-2026-04-01`.

Taken together, a developer planning around cloud sandboxes has one status and one header value to track. A team that runs `claude-opus-5-5` on the Claude API and a team that runs `claude-sonnet-5-6` on Claude Platform on AWS are both using the beta and both need `managed-agents-2026-04-01`.